**Ticket template: definition of done for a Safety Case response**

Teams that answer Safety Cases by file can paste these criteria into each tracking ticket. A Safety Case, in the Enterprise Frontier Safeguards beta, is a JSON file that Anthropic places in your Case bucket to ask for an investigation of a set of messages. The team has 7 calendar days to respond.

**Criterion 1: Written.** The response file is in `review-responses/`. Record when it was written. That moment decides timeliness: a valid file written on the seventh day is on time even if Anthropic's scheduled check reaches it after the deadline has passed.

**Criterion 2: Waited.** One day has gone by since the write, which leaves room for the scheduled check.

**Criterion 3: Closed.** The Safety Case file under `review-cases/` shows `status.type` as `closed`. Anthropic rewrites the file with that value when it reads a valid response. Until then the value is `open`, and the ticket stays in progress.

**Criterion 4: Confirmed.** The same file shows the reason `responded`, as in this excerpt:

```json
{
  "status": {
    "type": "closed",
    "reason": { "type": "responded" }
  }
}
```

**Alternate path for criterion 4.** The file may hold `null` in `status.reason`, which can happen even if Anthropic has the response. On Claude Platform, look up the Safety Case through the Safety Cases API, which always supplies a reason, and copy that reason into the ticket.

Move the ticket to done only when criteria 1 through 4 are met. An upload alone satisfies just the first.